Launch week is approaching, and a release manager fears that a custom language model will buckle once real traffic arrives. He asks how another large company handled the same moment. According to Anthropic's case study, SK Telecom (SKT), which runs Claude in Amazon Bedrock for customer support, relied on Amazon Bedrock in two ways. It served SKT's custom models, and it rapidly scaled resources to ensure a stable launch of large-scale LLM (large language model) services. The case study adds a second factor beyond the platform itself: close collaboration between AWS and Anthropic facilitated swift issue resolution and an efficient deployment process. For the release manager, the account names both the hosting and scaling role of Amazon Bedrock and the cooperation between the two companies behind SKT's deployment.